If a plugin lives in a directory named `coder`, its customized package should be called `coder.plugin`. The output file always takes the original directory name, and customization is limited to filling in placeholder values and updating content, with the names of the plugin and its files left alone. Claude gets this instruction from Anthropic's cowork-plugin-customizer skill, published in the knowledge-work-plugins repository.